**Decision Guide: Which Datadog Objects Have Which Tools in Claude?**

The Datadog connector for Claude, listed on Claude's marketplace, names each of its tools with a verb and a Datadog object. Reading those names shows which actions are listed for each object.

**For hosts, services, service dependencies or dashboards,** the connector lists one search tool each:
- `search_datadog_hosts`
- `search_datadog_services`
- `search_datadog_service_dependencies`
- `search_datadog_dashboards`

No tool in the list gets, creates or edits any of these four by name.

**For monitors,** the situation is the same. The single monitor tool is `search_datadog_monitors`.

**For incidents,** there are two tools. One is a search, `search_datadog_incidents`, with a plural noun. The other is `get_datadog_incident`, with a singular noun.

**For metrics,** there are three tools. `search_datadog_metrics` is the search, and two names begin with "get": `get_datadog_metric` and `get_datadog_metric_context`.

**For notebooks,** there are four tools, more than for any other object:
- `search_datadog_notebooks`
- `get_datadog_notebook`
- `create_datadog_notebook`
- `edit_datadog_notebook`

Notebooks are the only object in the connector's list with tools named "create" and "edit". A user choosing between a dashboard and a notebook will find only a search tool for dashboards, while notebooks have search, get, create and edit tools.

| Object | search | get | create | edit |
|---|---|---|---|---|
| Hosts, services, service dependencies, dashboards | yes | no | no | no |
| Monitors | yes | no | no | no |
| Incidents | yes | yes | no | no |
| Metrics | yes | yes (two tools) | no | no |
| Notebooks | yes | yes | yes | yes |